**Q: Isn't 10,000 max tokens overkill for a little chatbot? I thought that limit only covered the visible answer.**

It covers more than that. The Kotlin client in the Model Context Protocol (MCP) "Build an MCP client" tutorial uses the model `claude-haiku-5-5`, which thinks adaptively unless told otherwise. The `max_tokens` setting caps thinking plus the reply together, so the value has to leave room for both. That is why the number is generous. The tutorial defines three constants:

```kotlin
private const val MODEL = "claude-haiku-5-5"
private const val MAX_TOKENS = 10_000L
private const val MAX_TOOL_TURNS = 10
```

`MODEL` selects the Claude model and `MAX_TOKENS` is passed as the max tokens value on the request. `MAX_TOOL_TURNS` is a separate limit: the client's tool-calling loop repeats until Claude answers without tool calls or this limit of 10 is reached.